Starting each export window exactly where the previous one ended loses Artifacts without any warning: an item whose index update trailed its publish can be missed by both windows. The remedy is to overlap the windows generously and remove the resulting repeats using each Artifact's `id`. This guidance applies to incremental exports built on the `updated_at` time filters of List Code Artifacts, `GET /v1/compliance/apps/code/artifacts`, in the Claude Compliance API.